# How to recover from a failed summary without blocking the conversation

This procedure covers background compaction with the Anthropic Python SDK on the Claude API. In this pattern a compaction request summarizes the history in a separate thread while new turns continue.

1. **Opt in.** The feature is a Messages API beta limited to select models, such as `claude-opus-5-6`, and needs `betas=["compact-2026-09-04"]`. Beta headers like this one open experimental features and new model capabilities ahead of the standard API.

2. **Track one request.** Hold its future in `pending`, and hold the number of messages it carried in `sent`.

3. **Inspect the result before each turn.**

```python
if pending is not None and pending.done():
    summary = pending.result()
    if summary.stop_reason == "compaction":
        history[:sent] = [{"role": "assistant", "content": summary.content}]
    pending = None
```

4. **Change nothing when the block is missing.** This test matches the one in the ordinary, blocking compaction loop. Any `stop_reason` besides `"compaction"` means no summary was produced, and `history` stays whole.

5. **Let the size check try again.** `pending = None` sits outside the inner `if`, so it runs on failure as well as success. With nothing outstanding, the program is free to send a fresh compaction request.

6. **Protect thinking in the newer turns.** Turns that arrived during summarization are kept turns: they remain after the block. If your model has preserved thinking and you return thinking blocks to it, the thinking in those turns is valid only as long as the conditions for kept thinking are met. Send the swapped history on the very first request after the block arrives.

The conversation continues to grow until a swap succeeds, so begin compacting while the context window has room for more turns.